**The Anthropic MCP Apps Figma community file**

The Anthropic MCP Apps Figma community file contains a carousel template for the screenshots that an MCP App submits to the Claude Connectors Directory. An MCP App is a remote MCP server that surfaces interactive UI, and its directory listing shows screenshots in a carousel. The file is at https://www.figma.com/community/file/1597641111449594397/mcp-apps-for-claude.